**The `timeout` argument on subagent calls**

The `timeout` argument bounds a single API call. In Anthropic's Python orchestration mode example for the Claude API, each subagent (a nested agent loop working on one subtask of a parallel fan-out) passes it on every request it makes:

```python
REQUEST_TIMEOUT_SECONDS = 600

# inside client.messages.stream(...)
timeout=REQUEST_TIMEOUT_SECONDS,
```

Because the bound applies per request, a dropped connection degrades only the subagent that made the call and does not stall the whole run. Shell commands have a separate limit, `BASH_TIMEOUT_SECONDS = 60`.